**What can Claude actually do with our agency's Outlook and Teams once the Microsoft 365 connector is on?**

In Claude for Government, the Microsoft 365 connector gives Claude Desktop read and search access to your agency's Outlook mail, calendar, and files in OneDrive and SharePoint. It can also read Teams chats.

Making changes depends on your administrator. If they choose write permissions, Claude can additionally send mail, change calendar events, create or replace files, and post in Teams. Which of those actions are available follows from the particular write permissions selected, so an agency that selects none gets a connector that reads and searches but does not send, edit, or post.